An office purchasing assistant pauses before placing a large chair order and waits for a manager's approval. The manager types "yes, go ahead" in the chat, the app forwards the text to the agent, and the order stays pending. Typing "cancel that" on another day didn't stop a running job either.

The app runs on Claude Managed Agents with async tools (in beta, header `managed-agents-2026-04-01`), and it sends chat text as a `user.message` event. A message neither allows nor denies a tool call, so the approval button has to send a confirmation for that call. A message also doesn't close a call or end a script by itself, except after some kinds of stop. When open scripts must end, the app sends a `user.interrupt` event, which ends every open script of the threads it reaches and closes their open calls.